**Scopes in the Zoom Scheduler API**

Scope names in the Zoom Scheduler API are defined per operation, according to the Scheduler reference in the rest-api skill of the partner-built Zoom plugin for Claude. The reference adds that these operations frequently use granular scope names. Because of this, it advises checking the Zoom API Hub page for the specific operation to get the exact scopes before implementation.